**`role 'system' must precede an 'assistant' message`: automatic recovery**

The Claude API returns `role 'system' must precede an 'assistant' message or end the array` as a 400 when a system message sits at a position it doesn't accept. Claude Code places some of its reminder and attachment text in system messages inside the conversation. When one is refused for its position, Claude Code retries the request once and sends that text as ordinary user messages. It has recognized this wording since v2.1.280. Related placement wordings, for example `use the top-level 'system' parameter for the initial system prompt`, are handled the same way.